Locating a contact, lead or deal, adding a note or task, and getting an answer to a pipeline question are all covered by one part of the Zapier for Sales plugin for Claude. The search runs through Zapier against any of six CRMs (customer relationship management systems): LeadConnector, Close, Pipedrive, HubSpot, Salesforce or Follow Up Boss. The plugin's marketplace listing names this component lead-lookup.